**Q: How do I find out how many tokens my agent costs before the user has typed anything?**

Count the static prefix, meaning the system prompt plus the tool definitions. The Claude Cookbook guide "Cost Optimization on the Claude API" (published August 9, 2026) does this with the Anthropic Python SDK. It passes the real system prompt and tools to `client.messages.count_tokens`, adds a minimal placeholder user message ("hi"), and reads `.input_tokens` from the result:

```python
import anthropic

client = anthropic.Anthropic()

n_tokens = client.messages.count_tokens(
    model=MODEL,
    system=SYSTEM_PROMPT,
    tools=TOOLS,
    messages=[{"role": "user", "content": "hi"}],
).input_tokens
print(f"Static prefix (system + tools): {n_tokens:,} tokens")
```

Here `MODEL` is your model name, `SYSTEM_PROMPT` is your system prompt string, and `TOOLS` is your list of tool definitions. The number tells you what the fixed part of the agent weighs before a real user turn is added.